Two conditions decide whether an account is eligible to see a month-by-month view of how its owner works with Claude. The first is the plan, which has to be Free, Pro, Max, or Ultra, since Team and Enterprise are excluded. The second is memory, which has to be turned on. These are the requirements Anthropic lists for Claude's monthly recap, which it described at announcement as still rolling out to accounts.